**Question:** We only want the Claude add-in in Excel and PowerPoint, with no Outlook. Which part of the manifest do I strip out?

**Answer:** Nothing needs removing to exclude Outlook. The claude-for-msft-365-install plugin produces Outlook's manifest as a separate file, so you simply don't generate it. Its `build-manifest.mjs` script writes one file per host: the `office` argument produces `manifest.xml` for Excel, Word and PowerPoint, and the `outlook` argument produces `manifest-outlook.xml`. Outlook has its own template because Microsoft's `MailApp` schema is distinct from the `TaskPaneApp` schema that Excel, Word and PowerPoint share. Run only the `office` build and Outlook stays out of your deployment.